**Reviewing findings first, and keeping quick questions in the conversation**

Claude decides whether a message in a Claude Code project (public beta on Pro, Max, Ultra, Team, and Enterprise plans) gets an answer in place or becomes a thread, a session for carrying out a task. If it spins up a thread for what you intended as a quick question, reply "Answer that here instead of starting a thread". If you'd like to look over a list of problems before any of them turns into thread work, ask up front: "Tell me what's wrong in these repositories and don't fix anything yet".